**Q: Our requirements process is weeks of workshops, sign-offs and someone typing it all up. What replaces that if we plan with Claude?**

What you describe is the Plan stage of the traditional software development lifecycle (SDLC): a committee gathers requirements, workshops and sign-offs distill them, and a person writes them up by hand. In the AI-native SDLC described in Claude Academy's playbook, Claude synthesizes pain points straight from the sources and captures them in a file called `intent.md`. That file has two properties: it is human readable, so your stakeholders can follow it, and it is machine actionable, so an agent can work from it. The related play, "Capture as intent.md," has no prerequisites.